The `oc-status/` folder belongs to the Litigation Counsel Plugin (`litigation-legal`) in Anthropic's claude-for-legal GitHub repository. It holds the output of one command:

```
/litigation-legal:oc-status
```

That command drafts weekly status-request emails to outside counsel, abbreviated OC. The plugin is built for in-house counsel who own many matters at once, most of them run by outside firms, and every output it produces is a draft for attorney review.